**How do received messages get out of an agent's inbox and into text Claude can read, in the Claude Cookbook's async multi-agent orchestration recipe?**

Two methods on the recipe's shared Python `Hub` class split the job. `drain(name)` empties the agent's inbox, swaps its `asyncio.Event` for a fresh one and returns the structured messages. `render(msgs)` formats them as text for appending to a tool result:

```python
def drain(self, name: str) -> list[dict]:
    msgs, self.inbox[name] = self.inbox[name], []
    self.event[name] = asyncio.Event()
    return msgs

@staticmethod
def render(msgs: list[dict]) -> str:
    if not msgs:
        return ""
    body = "\n".join(
        f'<agent-message from="{m["from"]}">\n{m["content"]}\n</agent-message>' for m in msgs
    )
    return f"\n\n[Messages received while you were working:]\n{body}"
```

Each message becomes an `<agent-message from="...">` block under the header "[Messages received while you were working:]". An empty list renders as an empty string.